**Q: I'm new to this. I opened the sample report from the Claude Cookbook tool evaluation notebook and there's a blob of JSON under "Tool Calls" for each task. How do I read it?**

That field is a JSON object keyed by tool name. Under each tool, `count` says how many times the agent called it during the task, and `durations` is a list with one timing per call. In the "Tool evaluation" notebook published September 10, 2025, the sphere surface-area task recorded:

```json
{
  "calculator": {
    "count": 7,
    "durations": [
      8.916854858398438e-05,
      9.226799011230469e-05,
      8.7738037109375e-05,
      8.368492126464844e-05,
      9.083747863769531e-05,
      0.0001010894775390625,
      0.00010538101196289062
    ]
  }
}
```

Seven calls produced seven entries. The notebook's Python agent loop tracks these numbers in a `tool_metrics` dictionary with the same shape.